A systems administrator at a book publisher is tired of maintaining folder permissions. After hearing that Claude can skip labeled files and email, she wonders whether that setting would let her relax the permissions.

Anthropic advises against it. It describes Claude's sensitivity label blocking, the Enterprise plan setting that keeps Claude from reading content with chosen Microsoft Purview labels, as "a best-effort filter that depends on the labels Microsoft reports." The filter works from what Microsoft tells it about a file or message. Anthropic also says that not all files or surfaces are covered, and gives that as the reason the setting "shouldn't replace your organization's own access controls." The administrator can have label blocking turned on, but the publisher's folder permissions should stay in place alongside it.